A `GET` request to `/v1/compliance/apps/sessions/remote/{session_id}/messages` fetches the conversation of one cloud session through the Compliance API. The session ID goes in the path, and a Compliance Access Key with the `read:compliance_user_data` scope goes in the `x-api-key` header. The endpoint supports eDiscovery (electronic discovery) exports and data loss prevention enforcement. It is open only to Claude Enterprise organizations, with coverage of some products in beta. An Admin API key (`sk-ant-admin01-...`) gets 403 Forbidden.

```bash
curl --fail-with-body -sS \
  "https://api.anthropic.com/v1/compliance/apps/sessions/remote/cse_01WpQrStUvXyZaBcDeFgHjK6/messages" \
  -H "x-api-key: $ANTHROPIC_COMPLIANCE_ACCESS_KEY" \
  -H "anthropic-version: 2026-10-21"
```